**I saved a container ID a couple of months back and tried it today, expecting Claude to restore my files. The request errored. How do I revive it?**

You can't revive it. Containers for the Claude API's code execution tool expire 30 days after creation, and an expired one is not reusable. A request that references it returns an error and does not restore the container. Restoration only works for a checkpointed container that is still inside its 30-day window.

To get going again, resend the request with the `container` parameter removed. The API then gives you a new container, and the response's top-level `container` object carries its `id`. Store that new ID in place of the old one for later requests.